**Leaving the old turns behind after compaction**

Dropping the history and carrying on from the API's summary takes a new thread, because a Claude message thread (beta) is append-only. Two checks come first. The summary block's `content` must not be `null`. And if the response shows `stop_reason: "refusal"`, the messages handed to that call are no longer held by the SDK thread helper and belong in the next request. Then start a thread from the helper's params whose `messages` is a single `assistant` message containing just the `compaction` block. Threads support this threshold compaction on the Claude API, Claude Platform on AWS, and Claude in Microsoft Foundry.